During a handover at a laundromat-network software vendor, the outgoing engineer pasted two long hashes into a ticket with no labels. One ends in `6593` and the other in `f94b`. The incoming engineer knows only that they relate to the containers linking Claude to machine-status tools.

Those endings fit the two image digests of Claude Enterprise MCP tunnel release 3.0.0 (December 15, 2026), which were:

```
tunnel-gateway v1.0.0
sha256:c146ff0fe686494319ef97252d598165e0ae04f75ab0be15b1639bb4db176593

tunnel-client v0.4.9
sha256:c2c8d7e0b49f5cd892d76e9912d87a7c543d929425637d7d2fa7a57d1444f94b
```

`tunnel-gateway` is the proxy image, which also ran the setup component, and `tunnel-client` is the tunnel client image. The engineer should compare the full strings before labelling them. On Docker Compose, matching these digests against the deployment directory's `.env` file identifies the install as release 3.0.0.